End of week 1, day 14 and day 30 are the three dates to book before a new employee's first day. The first checks for missing needs and unclear points at a stage when fixes are cheap. The second brings the first real two-way feedback on how the work is going, and the third gives an honest read on whether the person fits. This 30-day plan comes from the hiring-screener skill's onboarding reference in Anthropic's Small Business plugin.